Message threads are a known limitation of client-side fallback, the beta Claude SDK middleware that retries refused Messages API requests on a list of fallback models. When the refused request is one that continues a thread, the retry fails. This reaches further than code that uses threads deliberately, because the SDK's tool runner uses them by default. An app that pairs the tool runner's default behavior with the middleware is therefore affected.